**How to bring an existing Python script into an Agent Skill**

Suppose a developer has a Python script that processes PDFs on a Windows laptop and wants to bundle it in an Agent Skill, where Claude runs it in a code execution environment. Four changes prepare it for sharing.

**1. Convert the paths.** Replace every Windows-style path with forward slashes, in the script and in `SKILL.md`. `scripts\fill_form.py` becomes `scripts/fill_form.py`.

**2. Declare the packages.** A library installed on the laptop may be absent where the Skill runs. Wording like "Use the pdf library to process the file" takes installation for granted. List each required package in the instructions, showing the install command and then the usage:

````markdown
Install required package: `pip install pypdf`

Then use it:
```python
from pypdf import PdfReader
reader = PdfReader("file.pdf")
```
````

Verify availability as well. On claude.ai, Skills can install packages from npm and PyPI. On the Claude API there is no network access and no runtime package installation, so check the package against the code execution tool documentation.

**3. Account for every value.** Go through the script's hard-coded numbers and settings. Any that lacks a justification is a "voodoo constant", and an effective Skill has none. Either supply the reason for the value or remove it.

**4. Make the script carry its own weight.** It should solve the problem and not defer to Claude. Give it explicit error handling with helpful messages, for example naming a field that was not found and listing the available ones. Document the script clearly, including the command that runs it, such as `python scripts/fill_form.py input.pdf fields.json output.pdf`.